Warehouse slotting plans come from a C# backend that sizes its output limit to the length of the finished plan. Since the developer turned up how hard the model works, plans arrive cut short.

The limit is `max_tokens`, written `MaxTokens` in C# and Go and `maxTokens` in Java and PHP. It is a hard cap on total output, meaning the model's thinking plus its response text, so a value sized for the visible plan leaves too little room once thinking grows. Higher effort (`output_config.effort`, the control over token spending) calls for a large limit, and the threshold depends on the model:

- Claude Fable 5.1: at `high` and above
- Claude Fable 5: at `high` and `xhigh`
- Claude Opus 5.5: at `xhigh` or `max`

Both Fable models default to `high`, so they need the large value even when effort is unset.